Three names with AWS or Amazon in them sit on a whiteboard at a freight-tracking company, and an engineer has written "same thing?" underneath. She is building a delay-investigation agent on Managed Agents and wants the requests that her service sends to it to show up beside the rest of her traces.

For OpenTelemetry tracing in the Anthropic SDK, they aren't the same. Claude Platform on AWS supports it for both the Messages API and Managed Agents. Amazon Bedrock and Amazon Bedrock (bedrock-runtime) list support for the Messages API only. The choice of model doesn't change this, since each listed API is covered on all models.

Claude Platform on AWS fits her agent. With the latest SDK installed and a tracer provider registered before the first call, the SDK emits a span for each request, including events sent to a session. Model requests inside the session are covered by API tracing instead.